A meal-kit company's chat agent answers "Can I swap my Thursday box?" by alternating between Claude and two tools, one that reads delivery slots and one that edits orders. When a swap goes wrong, the logs hold only the final reply, and nobody can reconstruct which tools ran along the way.

Tool executions are covered by OpenTelemetry tracing in the Anthropic SDK. A span is the record of a single operation in a trace, and the SDK can emit two kinds: one for each request that it sends, and one for each tool use that the SDK's tool runner runs. If the agent's tools are executed through the tool runner, every slot lookup and order edit gets a span of its own alongside the request spans.

The application registers an OpenTelemetry tracer provider before the first traced call, and its exporter delivers both kinds of span to the company's observability platform.